**Q: Why does `/model` in Claude Code sometimes ask me to confirm and sometimes just switch? Can I control that?**

The confirmation is tied to the prompt cache. Each model has a separate cache, so a switch makes the next request reread the conversation with no cache hits. When you run `/model` at the terminal, Claude Code asks first only if two things are true at once: the cache is still warm (its entries haven't expired from inactivity), and the model you're moving to wasn't the one that produced the last response. If either condition fails, there is no prompt.

You can override the behavior in either direction with a PreModelSwitch hook, which can require the confirmation or skip it.